Blocking content, checking uploads as they happen, and viewing labels after the fact are the three things an organization can do with Microsoft Purview sensitivity labels in Claude Enterprise. Blocking applies to labeled content in the Microsoft 365 connector and Claude for Microsoft 365. Real-time checks on files uploaded to chats and projects run through inference hooks, the link between Claude and the organization's data security tools. The retroactive view of labels on uploaded files comes from the Compliance API.